**We want to commit our Claude Managed Agents agent definitions to git. Our MCP server needs a token, so would that token end up in the repo?**

It doesn't have to, because the token is never part of the agent. Claude Managed Agents (beta header `managed-agents-2026-04-01`) keeps MCP configuration apart from MCP secrets. The body you send to `POST /v1/agents` describes the server with three fields, `type`, `name` and `url`, and has no auth in it:

```json
"mcp_servers": [
  { "type": "url", "name": "my-tools", "url": "https://my-mcp-server.example.com/sse" }
]
```

Credentials for that server URL are kept in a vault, a separate resource that holds them. You bring the vault in later, when you start a session with `POST /v1/sessions`, by listing its ID:

```json
"vault_ids": ["vlt_abc123"]
```

So the agent says which server to use, and the session supplies the vault with the credentials for it.